A beekeeping supply shop's assistant has a sanity check that pairs every tool call with its outcome. The check flags a response as corrupt: Claude asked for the shop's own order lookup and also began a web search about mite treatments, but the search shows no result.

The response is valid. In the Claude API, one response can hold a `tool_use` block for a client tool (run by the shop's code) and a `server_tool_use` block for a server tool (run by Claude internally) that has no result block. The absence means the server call is not complete yet. Its result block comes in a later response.

The check should label such a call as pending. To proceed, the shop runs the order lookup and replies with a user message containing only the client `tool_result` blocks, using the same `tools` array as before.